Create, delete, list and reset are the four actions that appear in the names of the sandbox tools offered by one Claude marketplace plugin for Intuit API integrations. Written in full, the tools are `Intuit_developer_sandbox_create`, `Intuit_developer_sandbox_delete`, `Intuit_developer_sandbox_list` and `Intuit_developer_sandbox_reset`. The plugin that lists them, and that walks developers through sandbox setup before a first QuickBooks API call, is Intuit Developer.